For a sports-statistics app, one fan question can send Claude through several rounds of searching, opening pages and crunching numbers, all inside a single API request. The developer wants those intermediate results cached but has no chance to insert markers while the loop is running.

The Claude API handles this for server tools such as web search, web fetch and code execution. Before running the next iteration of the agentic loop, it places a cache breakpoint on the server tool result automatically. Later iterations in that request read the growing prefix from cache and skip reprocessing it.

There is one condition: the request must already include at least one `cache_control` marker, for example `cache_control: {"type": "ephemeral"}` on the last tool in `tools`. Requests without prompt caching get no automatic breakpoint. The automatic one always uses the default 5-minute TTL (cache lifetime).